An administrator is writing an internal FAQ before rolling out Claude for Excel. His organization has set its own retention period for Claude data, so his draft says that spreadsheet conversations follow that period. A colleague asks whether that is really true for the add-in.

It is not: Claude for Excel does not inherit custom data retention settings that an organization might have set. The FAQ should describe the add-in's own rule. Inputs and outputs are deleted on the backend within 30 days of receipt or generation, except in the cases outlined in the privacy article "How long do you store my organization's data?"

One more detail belongs in the entry. Data is cached for a number of hours after deletion, so that users can access context in recently closed workbooks. He rewrites the answer with the 30-day window, its exceptions and the cache.